**Practice problems: predict the Compliance API Activity Feed response**

A parent organization has two linked organizations, North and South. A *copy* is the duplicate of a sign-in, sign-out, or security setting change that the feed makes for a linked organization. An *account-level activity* belongs to a member's account and has a `null` `organization_id`.

**Problem 1.** A North member on a verified domain signs out in January 2027. What does North's restricted key return, and what does the parent key return without filters?

*Solution.* North's key returns North's copy of `user_logged_out`; keys for one linked organization get copies in place of account-level activities. The parent key returns the account-level original and never a copy.

**Problem 2.** The parent key is used again, this time with `organization_ids[]` set to North. Does North's copy appear?

*Solution.* No. Filtering does not make copies visible to a parent key. Remove the filter to read the original.

**Problem 3.** An account-level `claude_user_settings_updated` entry shows `null` for each `previous_value` and `current_value`, `0.0.0.0` for `ip_address`, and `UNKNOWN` for `user_agent`. Did the member clear their settings?

*Solution.* The entry cannot tell you. Those values are the placeholders used when the activity was recorded for a member on a domain the parent organization has not verified. After verification most of the details return, though some may not.

**Problem 4.** A `user_consent_revoked` activity was recorded without an `organization_id`. Would widening the `created_at` window find it?

*Solution.* No. Both `user_consent_revoked` and `user_consent_recorded` are returned only with an `organization_id`, and the recording date makes no difference.